**Quick one before I pitch this internally: if we adopt Claude Managed Agents on Amazon Bedrock, is Anthropic or AWS on the other end? And is it generally available yet?**

AWS is on the other end. On Amazon Bedrock, Claude Managed Agents is operated by AWS and billed by AWS. Your application sends its requests to Amazon Bedrock, and each request is signed with your AWS credentials.

As for availability, the Amazon Bedrock offering of Claude Managed Agents is in beta, so describe it that way in your pitch. In short, the operator is AWS, the bill comes from AWS, the destination for requests is Amazon Bedrock, and authentication is request signing with AWS credentials.